**Our team lead insists on eyeballing every shell command before the agent executes it. Does the `auto` policy in Claude Managed Agents satisfy that?**

It does not. With `auto`, the server evaluates each tool call, and a call that it judges safe executes before any person sees it. The effects may not be reversible. For a tool whose calls need a person's review first, set `always_ask`, which pauses for your approval. You can apply it to `bash` alone and keep `auto` as the toolset default:

```json
{
  "type": "agent_toolset_20260401",
  "default_config": { "permission_policy": { "type": "auto" } },
  "configs": [
    { "name": "bash", "permission_policy": { "type": "always_ask" } },
    { "name": "web_fetch", "enabled": false },
    { "name": "web_search", "enabled": false }
  ]
}
```

Your lead's decision goes back as a `user.tool_confirmation` event.